**Finance wants our Claude Enterprise spend split by cost code. The catch is that plenty of chats happen outside any project. Can a report include those?**

Yes, if your organization is eligible. Since December 16, 2026, the Usage and Cost Analytics API can break down usage and cost by tag, and a cost code is one example of such a tag. The breakdown spans projects as well as the chats and sessions outside them, so activity that doesn't belong to a project can be reported by tag too. The capability is in beta for eligible Claude Enterprise organizations. Anthropic's guide "Include chat and session tags in a report" covers the details.